The Zoom Video SDK UI Toolkit fits into a React component through `useRef` and `useEffect`. In the pattern shown by the partner-built Zoom plugin for Claude, a ref is attached to a container div, `joinSession` runs inside the effect, and `closeSession` runs in the effect's cleanup function. The dependency array is `[jwt, sessionName, userName]`.

```jsx
function VideoSession({ jwt, sessionName, userName }) {
  const containerRef = useRef(null);

  useEffect(() => {
    const config = {
      videoSDKJWT: jwt,
      sessionName,
      userName,
      sessionPasscode: "abc123",
      featuresOptions: { video: true, audio: true, chat: true, users: true, leave: true },
    };

    if (containerRef.current) {
      uitoolkit.joinSession(containerRef.current, config);
    }

    return () => {
      if (containerRef.current) {
        uitoolkit.closeSession(containerRef.current);
      }
    };
  }, [jwt, sessionName, userName]);

  return <div ref={containerRef} style={{ height: '600px' }} />;
}
```